**System prompts in the Claude API**

A system prompt is a piece of text that a developer sends to Claude alongside the conversation in order to customize how Claude responds to user input. With one in place, the developer shapes Claude's tone, its style and its approach to fit a particular use case, instead of getting generic answers.

Mechanically, a system prompt is nothing more than a plain string. In Python it is passed to the `client.messages.create` call through the `system` parameter, next to `model`, `messages` and `max_tokens`. The following request sets Claude up as a math tutor:

```python
system_prompt = """
You are a patient math tutor.
Do not directly answer a student's questions.
Guide them to a solution step by step.
"""

client.messages.create(
    model=model,
    messages=messages,
    max_tokens=1000,
    system=system_prompt
)
```

Here `client` is the API client, `model` holds the model to call, and `messages` holds the conversation. The tutoring instructions travel as their own argument, `system=system_prompt`.

Three benefits follow from supplying such a string. First, it gives Claude guidance on how to respond. Second, when the prompt names a role, Claude tries to respond the way a person in that role would. The opening line of the example, "You are a patient math tutor," is a role of this kind, so Claude aims to reply as a patient tutor would reply to a student. Third, the prompt helps keep Claude on task. The remaining two lines of the example spell out that task: hold back direct answers, and lead the student toward a solution one step at a time.